"We're developing at startup speed with enterprise reliability" is how CTO Paul de La Rochefoucauld summed up development at Medgate, a telemedicine company serving Switzerland and Germany, after it piloted Claude Code. Once the pilot had proved successful, the company chose to extend both Claude Code and the consultancy OWT's methodology to all of its engineering organization, as Anthropic's case study reports.